**Q: Go, Claude Managed Agents. Need every version of one agent. Do I write my own paging loop?**

No, the Anthropic Go SDK has an auto-paging iterator for this. `client.Beta.Agents.Versions.ListAutoPaging` takes the context, the agent ID and an `anthropic.BetaAgentVersionListParams{}` value, and it returns an iterator over all versions of that agent:

```go
iter := client.Beta.Agents.Versions.ListAutoPaging(ctx, agent.ID, anthropic.BetaAgentVersionListParams{})
count := 0
for iter.Next() {
    version := iter.Current()
    fmt.Println(version.Version)
    count++
}
if err := iter.Err(); err != nil {
    panic(err)
}
fmt.Printf("%d versions\n", count)
```

`iter.Next()` drives the loop and `iter.Current()` gives you the version at the current position. The call itself returns only the iterator, so errors are read from `iter.Err()` once the loop has finished. Multiple versions exist because every update that changes the agent creates a new one.